`voyage-code-4` and `voyage-code-3` are two generations of Voyage AI by MongoDB's text embedding model for code. The newer `voyage-code-4` is optimized for code retrieval and agentic coding applications, and `voyage-code-3` is its previous generation. Each has a 32,000-token context length and supports vectors of 256, 512, 1024 (default), or 2048 dimensions. Claude Platform has no Anthropic embedding model, so this is a third-party option. Using the `voyageai` Python package:

```python
import voyageai

vo = voyageai.Client()
result = vo.embed(["def add(a, b): return a + b"], model="voyage-code-4", input_type="document")
```